Busy leaders read the first 3 lines of a status report, so those lines should carry the headline and be made to count. That claim and the advice built on it appear under the tip "Lead with the headline" in the status-report skill, which Anthropic's Operations plugin provides for generating reports to leadership or stakeholders.